**Debugging Failed Queries in the `sql-queries` Skill**

The Data Analyst plugin in Anthropic's GitHub repository anthropics/knowledge-work-plugins includes a skill named `sql-queries`, a set of written instructions for producing correct, performant SQL across data warehouse dialects such as Snowflake, BigQuery, Databricks and PostgreSQL. For the moment when a query fails, the skill gives Claude a checklist of six items, in this order: syntax errors, column not found, type mismatches, division by zero, ambiguous columns, and GROUP BY errors.

Two of the six concern how a query names its columns. A "column not found" error calls for verifying the column names against the schema, looking for typos and for differences in letter case. The skill singles out PostgreSQL here, because PostgreSQL is case-sensitive for quoted identifiers. The ambiguous column error is met with a standing rule: in a JOIN, always qualify each column name with its table alias, the short name given to a table in the query. The skill's own cohort retention query follows this rule:

```sql
FROM cohorts c
LEFT JOIN activity a ON c.user_id = a.user_id
```

Both `cohorts` and `activity` have a `user_id` column, and the prefixes `c.` and `a.` state which one is meant.

Type mismatches concern the values in a column rather than its name. When a comparison involves different types, the skill's instruction is to cast explicitly, meaning to convert the value to the intended type in the query text. It shows two ways of writing such a conversion to a date:

```sql
CAST(col AS DATE)
col::DATE
```